Claude Duet can work with a user's Claude projects, and the user chooses which projects it sees. There is one limit tied to project type: Claude Duet can't message classic projects. Classic projects are the kind distinct from the new version of projects (beta), which owners on Team and Enterprise plans can turn on.